After inheriting a Python project that uses the Claude API, Sofia finds variables called `spec1`, `spec2` and `new_spec`. Each describes a function that Claude can call, but she has to open every dictionary to work out which function it belongs to.

A good naming pattern for tool schemas solves this: name each schema variable after its function and add the suffix `_schema`. A tool schema is the dictionary holding a tool's `name`, `description` and `input_schema`. Pairing `function_name` with `function_name_schema` keeps the schemas organized and easy to match with their functions. Sofia renames hers accordingly:

```python
def get_current_datetime(date_format="%Y-%m-%d %H:%M:%S"):
    if not date_format:
        raise ValueError("date_format cannot be empty")
    return datetime.now().strftime(date_format)

get_current_datetime_schema = {
    "name": "get_current_datetime",
    # ... description and input_schema
}
```